**Cost basis strategies in TRES Finance**

FIFO, LIFO, AVG, MAX_GAINS, MAX_LOSSES and FIFO_IMPAIRMENT are six strategies for cost basis calculation in TRES Finance. Viewing the strategy or changing it can be done from Claude Code, as can checking status, reviewing financial issues and triggering recalculation. These tasks fall to a skill in the TRES Finance Plugin whose name is `tres-cost-basis`.